Claude can reformat older performance reports to match a new dashboard structure. After Claude has built a current campaign analysis, the user attaches the earlier reports and asks for them in the same format. Claude preserves the data and insights while restructuring everything to match. A sample request: "Reformat these older reports to match the new structure—keep all the original data and insights, just reorganize into the current template format."